**Interrupt events and other empty union members in Go SDK v2**

A pointer to an empty struct is how Claude Go SDK v2 expresses a beta union member that was formerly built from its type alone:

```go
event := anthropic.BetaManagedAgentsEventParamsUnion{
	OfUserInterrupt: &anthropic.BetaManagedAgentsUserInterruptEventParams{},
}
```

The one-value type no longer needs to be passed, which left four constructors with no argument, so they were removed. The example replaces `BetaManagedAgentsEventParamsOfUserInterrupt`. Apply the same pattern in place of `BetaManagedAgentsCredentialNetworkingParamsOfUnrestricted`, `BetaOutputBehaviorParamOfCreateNew` and `BetaManagedAgentsMultiagentRosterEntryParamsOfBetaManagedAgentsMultiagentSelfs`.